A plant's exports may use headers that the morning-plant-pulse engine in Anthropic's Claude for Manufacturing plugin does not recognise. Files it fails to place are not dropped silently; `context.files_not_used` lists each with a reason. For such a plant, and only for such a plant, a JSON file can give a file its role and a column its header:

```json
{"roles": {"<file>": "output"}, "columns": {"output": {"qty_good": "<header>"}}}
```

`pulse_compute.py` receives that file through `--manifest`. Breakdown-diagnosis records in YAML or JSON have their own location, `exports/diagnoses/` by default, which `--diagnoses` overrides.